A cursor in MCP Events, the Beta Model Context Protocol extension identified as `io.modelcontextprotocol/events`, marks a position in an event stream. The server defines that position, and the value is opaque to the client, which stores it after each delivery and presents it again when resubscribing. Cursors give at-least-once delivery under two conditions: the upstream system that produces the events is durable, and the client resumes from the last cursor it received. If either condition is missing, the at-least-once guarantee doesn't apply.